On its very first run, a brewery's batch-logging agent should already know the house conventions for units and batch numbers. The developer's idea is a throwaway warm-up conversation in which she dictates the rules and asks the agent to write them down.

Memory stores in Claude Managed Agents (beta) make the warm-up unnecessary. A memory store is a collection of text documents, called memories, that an agent reads across sessions, and it can be seeded with reference material before any agent runs. In the Python SDK, each memory is created with the store's ID, a `path` and its `content`:

```python
store = client.beta.memory_stores.create(
    name="Brewery Conventions",
    description="House rules for batch logs.",
)
client.beta.memory_stores.memories.create(
    store.id,
    path="/batch_log_rules.md",
    content="Volumes are in liters. Batch numbers start with the year.",
)
```

Seeding is an optional step. Each memory is capped at 100 kB, so longer rule sets belong in several files.